Mei, who administers her company's Zoom developer account, has a new private S3 bucket ready and is clicking through settings trying to find where to tell Zoom to send recordings there.

The setting she wants turns on Bring Your Own Storage (BYOS), the Zoom Video SDK feature that saves cloud recordings directly to a customer's Amazon S3 bucket. The Zoom plugin for Claude gives the steps:

1. Go to the Developer account web portal.
2. Navigate to Account Settings → General → Communications Content Storage Location.
3. Toggle Bring Your Own Storage on.
4. Click Manage Storage → Add Storage.

After adding storage, Mei chooses how Zoom authenticates to the bucket: either an AWS access key or cross account access through an IAM role.